# Worked Example: From Raw TRES Rows to a Ranked Address List

This example follows the rules of `tres-export-3rd-party-contacts`, a skill in the TRES Finance plugin for Claude Code that exports unnamed counterparty addresses. The numbers are illustrative.

**Collecting pages.** The skill calls the GraphQL query `accountTxsSummary` with `limit: 500`, `offset: 0`, `identificationState: "UNIDENTIFIED"`, `excludeInternalAccounts: true` and `fiatCurrency: "usd"`. Suppose `totalCount` comes back as 1,200. Since `offset` grows by 500 per call, three calls collect everything: offsets 0, 500 and 1000.

**Reading rows.** Each result carries `accountIdentifier`, `displayName`, `inflowTxCount`, `outflowTxCount`, `inflowFiatValue` and `outflowFiatValue`. Four of the rows, with `displayName` omitted, might be:

| accountIdentifier | inflowTxCount | outflowTxCount | inflowFiatValue | outflowFiatValue |
|---|---|---|---|---|
| 0xABC... | 10 | 0 | 600 | 0 |
| 0xabc... | 0 | 4 | 0 | 500 |
| KT1Xyz... | 6 | 0 | 900 | 0 |
| (null) | 1 | 0 | 50 | 0 |

**Deduplicating.** The query can repeat an address, for instance in different casings of one EVM address or in separate rows for sender and receiver context. The skill builds a dictionary keyed by `accountIdentifier.lower()`, so the first two rows merge. The merged entry keeps the casing seen first, `0xABC...`, and accumulates the figures: 10 inflow and 4 outflow transactions, 600 in and 500 out. The last row is skipped, as is any row whose identifier is empty or null.

**Sorting.** Total fiat volume is inflow plus outflow, ordered descending. `0xABC...` totals 1,100 and ranks above `KT1Xyz...` at 900, although neither of its raw rows did so alone. This order puts the most active counterparties, typically the first ones a user wants to label, at the top.